**Q: User roles in the product-legal plugin: what are the options?**

There are three. The practice profile, a configuration file written by the cold-start-interview skill of the product-legal plugin in Anthropic's claude-for-legal repository, records the role under "Who's using this" as one of these:

- Lawyer / legal professional
- Non-lawyer with attorney access
- Non-lawyer without attorney access

An attorney contact field follows, and it is filled in if the user is a non-lawyer. The template shows it like this:

```markdown
**Attorney contact:** [Name / team / outside firm / N/A — fill in if non-lawyer]
```

The role also decides which work-product header is prepended to outputs such as launch review memos, since lawyers and non-lawyers get different wording.